A usability researcher wants to measure whether people really read approval dialogs, without putting anyone's work at risk. She looks for a published design she can learn from.

Anthropic described one in August 2026, when it compared human review with Claude Code's auto mode, a classifier that screens tool calls. It hired 1,053 paid professional testers through a research vendor for a coding study. They worked in a test environment set up for the study, not in their own codebases or on real projects. Following blind-study design, they knew they were being evaluated but not which behavior was measured. Partway through each session, a single permission prompt was swapped for a clearly dangerous command, and the vendor recorded whether the tester approved it. Only the prompt's text changed, so approving it never ran anything dangerous.